**Entry probe and the price of the regime probe**

The entry probe of the Claude model × effort staircase walk runs the top tier at low effort. Being that tier's cheapest cell, it is budget-bounded. What follows a fail is not. The walk normally prunes by the cost of the incumbent, the cell recorded at a pass, but the top row has no incumbent before the first pass. Its rightward steps to higher effort are cost-unbounded by construction, and that exposure is the price of the regime probe.